# Briefing: what is in the Zoom plugin's `contact-center/` folder

**Location and purpose.** The folder `partner-built/zoom-plugin/skills/contact-center/` in the anthropics/knowledge-work-plugins GitHub repository holds the `build-zoom-contact-center-app` skill, whose slash name is `/build-zoom-contact-center-app`. It belongs to the partner-built Zoom plugin for Claude and serves as reference material once a request has been routed to a contact-center workflow. Its stated uses are app, web or native integrations, engagement context and state handling, campaigns, callbacks and version-drift troubleshooting.

**Shared files.** `SKILL.md` and `RUNBOOK.md` sit at the top level. Four folders hold the shared documents:

- `concepts/` has `architecture-and-lifecycle.md`.
- `scenarios/` has `high-level-scenarios.md`.
- `references/` has `versioning-and-compatibility.md`, `samples-validation.md` and `environment-variables.md`, the last giving standardized `.env` keys and where to find each value.
- `troubleshooting/` has `common-drift-and-breaks.md`.

**Platform subfolders.** `android/`, `ios/` and `web/` share one layout: a `SKILL.md`, lifecycle concepts, examples, a reference map and `troubleshooting/common-issues.md`. Android and iOS use `concepts/sdk-lifecycle.md` and `examples/service-patterns.md`, while the web folder uses `concepts/lifecycle-and-events.md` and `examples/app-context-and-state.md`.

**Coverage.** The guidance spans Contact Center apps in the Zoom client on the Zoom Apps SDK path, web channel embeds (chat, video, campaign), and native Android and iOS SDKs.

**Triggers.** Ten phrases are listed in the skill's front matter: "contact center sdk", "zoom contact center", "zcc", "engagement context", "engagement status", "campaign sdk", "scheduled callback", "getengagementcontext", "onengagementstatuschange" and "zoom contact center app".